One plan for the teacher and three worksheets for the students is the required output when Claude differentiates a science lesson. The plan is a single integrated, teacher-facing document, while the worksheets are purely student-ready. Writing a separate lesson plan for each of the 3 levels is never allowed, and neither is producing 3 documents in which teacher notes and student tasks are combined. The requirement is Rule R1 (Output structure) in the science reference of the `k12-lesson-differentiation` skill, from the anthropics/k12-teacher-skills repository.